**Zoom plugin, RTMS sentiment example: which API and model does it call, and is it tied to that provider?**

The `analyzeSentiment(text)` function in the partner-built Zoom plugin's RTMS skill (anthropics/knowledge-work-plugins) sends a POST to OpenAI's chat completions endpoint with model `gpt-3.5-turbo`, using `OPENAI_API_KEY` as a Bearer token, and returns `data.choices[0].message.content`. It is not tied to OpenAI: a comment in the code says any sentiment API, such as OpenAI or HuggingFace, can be used.

```javascript
async function analyzeSentiment(text) {
  // Use any sentiment API (OpenAI, HuggingFace, etc.)
  const response = await fetch('https://api.openai.com/v1/chat/completions', {
    method: 'POST',
    headers: {
      'Authorization': `Bearer ${process.env.OPENAI_API_KEY}`,
      'Content-Type': 'application/json'
    },
    body: JSON.stringify({
      model: 'gpt-3.5-turbo',
      messages: [{
        role: 'user',
        content: `Analyze sentiment (positive/neutral/negative): "${text}"`
      }]
    })
  });

  const data = await response.json();
  return data.choices[0].message.content;
}
```